**Decision Guide: Matching a Task to the DeepL Plugin for Claude**

The DeepL plugin, available in the Claude marketplace at claude.com/marketplace/plugins/deepl, handles several language tasks from chat. Its listing presents it as bringing high-accuracy translation into Claude. This guide pairs each task with the tool names that correspond to it.

*Is the task to translate a piece of text?* The plugin translates text across 100+ languages, and `translate-text` is the text tool named for that job.

*Is the material a whole document?* Entire documents can be translated as well, across the same 100+ languages. Three tools carry the word "document" in their names: `upload-document`, `get-document-status`, and `download-document`.

*Does the writing need different wording?* Rephrasing is one of the plugin's listed abilities, and the matching text tool is `rephrase-text`.

*Does the writing contain mistakes?* Users can have their writing corrected, and `correct-text` is the tool with that name.

*Do formality and tone matter?* The plugin lets users control both from the chat. None of its tool names refers to formality or tone specifically, although the listing includes this control among the plugin's abilities.

The first choice, then, is between text and documents. The text side has three tools, for translating, rephrasing, and correcting. The document side also has three, named for upload, status, and download.